**Q: I figured price was basically the whole reason nonprofits don't adopt AI. Did Anthropic hear anything different?**

It did. Anthropic said in its October 26, 2026 announcement of the Claude for Nonprofits plugin that cost is only one barrier, and that nonprofits named two others. The first was a shortage of people with the skills to put AI to work. The second was a shortage of tools built specifically for the way nonprofits operate. Anthropic tied its Claude Corps fellowship program, consulting partners, and webinars to the skills gap, and it tied the plugin's skills, built with nonprofits, to the tools gap.